After a merger, a brewing-supplies wholesaler has four order-assistant bots. They reach Claude through Microsoft Foundry, Claude Models on Google Cloud (Google managed), Amazon Bedrock and Amazon Bedrock (bedrock-runtime), one platform each. The developer inheriting them expects four different answers to one question: which Claude calls can show up in the company's monitoring dashboard?

For OpenTelemetry tracing, the answer is the same four times. OpenTelemetry is a vendor-neutral standard that records a request as a trace made of steps called spans. On each of these four platforms, it is available for the Messages API on all models, and no other API is listed. All four bots' Messages API requests can therefore be traced whichever Claude model they use.

Managed Agents is absent from this group's support. Tracing for it is listed only on the Claude API, Claude Platform on AWS and Claude Models on Google Cloud (Anthropic managed).